Priya keeps six terminal windows open with Claude Code agents running in each, and she wants her tmux status bar to show which sessions are alive. She also keeps losing track of agents that stopped to ask her something while she was in another window.

Claude Code 2.1.145 covered both needs. It added a flag that lists live Claude sessions as JSON, so a script can parse the output instead of scraping a screen:

```bash
claude agents --json
```

The release named tmux-resurrect, status bars and session pickers as the scripting uses it had in mind. The same version also changed the terminal tab title of `claude agents`, which began showing the count of agents awaiting input. With that count in the title, a window Priya has alt-tabbed away from still tells her when an agent needs attention.